**What counts as JSON output from a Claude Code hook**

JSON output, for a Claude Code hook that isn't async, means stdout holding exactly one JSON object, on one line or several, with only whitespace around it. Output not wrapped in `{` and `}` is plain text, which covers JSON arrays and quoted JSON strings. A single block that starts with `{` and ends with `}` but isn't valid JSON is a parse failure.

```text
{"continue": false}    JSON output
["a", "b"]             plain text
"hello"                plain text
{continue: false}      parse failure
```